Claude Sonnet 5 cannot take a system message partway through a conversation, and it also misses the betas for changing tools mid-conversation and for turn-scoped (`clear_at`) system messages, because all three features use one model list. That list holds Claude Sonnet 5.5, Sonnet 5.6, Haiku 5.5, Opus 4.8, Opus 5, Opus 5.5, Opus 5.6, Fable 5, Fable 5.1, Fable 5.2, Mythos 5, Mythos 5.1 and Mythos 5.2. It is the list for mid-conversation system messages.